Sofia runs operations for a small design studio and is building a personal assistant agent at the Agent SDK workshop (anthropics/agent-sdk-workshop). She keeps a text file of her preferences, such as short emails and no early meetings, and retypes them for the agent. What she wants is an agent that gets better the longer she uses it.

The `memory` tool category is meant for this: it is useful for anything that should improve over time. As one of the pre-built tool groups in the Python breakouts, it provides `save_memory` and `list_memories`, and it writes to the file `memory_store.json`. Sofia lists it next to the calendar tools in `config.py`:

```python
TOOL_CATEGORIES = ["schedule", "memory"]
```

To inspect what the agent has saved, she can look in `memory_store.json`.